The `k12-lesson-plan-creation` skill's `rendering/claude-artifact.md`, in Anthropic's anthropics/k12-teacher-skills repository, lists the math figures worth drawing with a Python script. They are coordinate planes, number lines, grid or dot paper, bar and line charts, fraction bars, clock faces, labelled shapes, circles and angles. Several have variants, such as blank or filled-in charts and clock faces with or without hands. Anything outside the list is built from lines, polygons, circles, arcs, dots and text.